**Holding resumed, idle Claude Code sessions until the startup timeout**

To have a resumed session with no work released by `--startup-timeout-min` rather than by a shorter `--release-idle-session-min`, a self-hosted runner on Claude Code v2.1.337 or later (Team and Enterprise public beta) needs one environment variable:

```bash
export CLAUDE_CODE_DISABLE_BOOT_IDLE_REPORT=1
```

Expect a monitoring side effect from `CLAUDE_CODE_DISABLE_BOOT_IDLE_REPORT`: while it is `1`, the metric `ready_idle_sessions` never moves from `0`, so a flat zero there can reflect this setting.